When Claude answers a question about a financial report that has been split into chunks, the prompt needs to carry both the question and the selected report text. One layout wraps the question in `user_question` tags and wraps just the relevant chunks in `financial_document` tags:

```
<user_question>
What risk factors does this company have?
</user_question>

<financial_document>
[the "Risk Factors" chunk]
</financial_document>
```

A prompt built this way, from retrieved chunks rather than the full report, is a Retrieval Augmented Generation (RAG) prompt.